A Go service for a drone-survey company measures how long each agent run takes. It subtracts the time on the "started" notification from the time on the "waiting" notification, and the results jump whenever the receiver has a hiccup.

The service is reading the `webhook-timestamp` header. In Claude Managed Agents webhooks (beta), that header is the clock of the delivery attempt. It is stamped when an attempt is signed and regenerated on each retry, so that the SDK's freshness check (payloads older than 5 minutes are rejected) doesn't refuse retries.

The moment when the event occurred is in the payload's `created_at`. The Go and C# SDKs name the field `CreatedAt`, and Java and PHP name it `createdAt`. Comparing `CreatedAt` on `session.status_run_started` and `session.status_idled` keeps retry delays out of the measurement.